The Compose service `cma-server` and the `cma-server-admin` command in self-hosted Claude Managed Agents carried different names in older releases, which matters during a rollback. Release 0.15.0 and earlier call the Compose service `cma-onprem`. Release 0.14.0 and earlier call the command `cma-onprem-admin`. The cutoffs differ by one version, so a rollback to 0.15.0 changes only the service name, while a rollback to 0.14.0 or an older release changes both. Write each rollback command with the names that belong to the release you are returning to.